# Seeing What Claude Code Is Doing: Diagnostics Added in the 1.0 Releases

Claude Code's 1.0 releases made more information visible to users, to logging systems and to hooks, which are commands tied to named events.

For logging systems, Claude Code offers OpenTelemetry (OTEL) logging. Version 1.0.28 attached `terminal.type` and `language` attributes, and 1.0.39 introduced the Active Time metric. The OTEL resource was expanded in 1.0.51 with `os.type`, `os.version` and `host.arch`, plus `wsl.version` if Claude Code is running on Windows Subsystem for Linux.

For hooks, 1.0.41 added `hook_event_name` to hook input, separated Stop hook triggering into Stop and SubagentStop, and allowed an optional timeout per command. Compaction received attention on two fronts: 1.0.48 added a PreCompact hook, and 1.0.51 moved the auto-compact warning threshold up from 60% to 80%.

For users at the prompt, two slash commands became more informative. The `/doctor` command could, as of 1.0.51, help identify and fix invalid setting files; that release also let `--append-system-prompt` work in interactive mode rather than only with `--print`/`-p`. The `/mcp` command, which shows MCP servers and their tools, gained a detailed tools display in 1.0.18 and tool annotations and titles in 1.0.44.

MCP handling improved beyond the display as well. SSE connections reconnected automatically on disconnect from 1.0.18, `resource_link` tool results were supported from 1.0.44, variables in server configuration were expanded from 1.0.48, and MCP server instructions were supported from 1.0.52.